The prefixes `slab/` and `safeguards-data/slab/` in your Amazon S3 bucket show when a workspace's change to customer-owned storage under Enterprise Frontier Safeguards (beta) has taken effect. Send test requests free of sensitive data until new objects land under one of them, then keep to test requests for 10 more minutes. Anthropic's servers don't all pick up the change together, so Sealed Safety Data might go to Anthropic-managed storage until that wait ends. The check fails for a shared bucket: if another workspace already sends data there, ask your Anthropic account team before sending real traffic.